**The ticket-queue prompt in "Automatic context compaction"**

The ticket-queue prompt in the Claude Cookbook tutorial "Automatic context compaction" (November 24, 2025) is a single user message sent to `claude-sonnet-4-6` through the Anthropic Python SDK's beta tool runner. It lists numbered steps (fetch, classify, research, prioritize, route, draft, complete, continue), and the first seven each name the tool to call, from `get_next_ticket()` to `mark_complete()`. Rules follow the steps:

```text
IMPORTANT RULES:
- Process tickets ONE AT A TIME in sequence
- Complete ALL 7 steps for each ticket before moving to the next
- Keep fetching and processing tickets until you get an error that the queue is empty
```